Tomasz looks after the build scripts for a small logistics company, and several of them call Anthropic's CLI, the command-line tool kept in the `anthropics/anthropic-cli` repository. His team lead has asked him to move those scripts to version 2 of the tool. His first plan was to install the newer version, run each script, and patch whatever broke by trial and error.

He has a documented route available. The upgrade to version 2 of the Anthropic CLI is done by following the migration guide, and that guide is published in the Claude API docs. The CLI repository itself directs anyone upgrading to version 2 to that guide. Tomasz should therefore open the Claude API docs, find the migration guide for the CLI, and follow it to bring his team onto version 2.